OpenTelemetry tracing is an opt-in capability of the Anthropic Rust SDK, which is in beta. You opt in with a Cargo feature:

```bash
cargo add anthropic --features opentelemetry-0_33
```

The work is then split in two. Your application registers the OpenTelemetry tracer provider, and the SDK emits one span per request to that provider. The docs.rs reference for the `anthropic` crate shows the setup under `telemetry`.